`spend_summary` is the per-member effective-limit report row returned, or `null`, in the response of the Claude API's beta Approve Spend Limit Increase Request endpoint. Its fields are `actor`, `amount`, `auto_raise`, `currency`, `period`, `period_to_date_spend`, `scope`, `source` and `spend_limit_id`. `period_to_date_spend` is a string in minor currency units that may carry up to three decimal places, such as `"12050.5"`, and it reads `"0"` when the spend reading is temporarily unavailable.